A developer building a market-research assistant has a lead agent and two helper agents in Claude Managed Agents (beta). She wants the lead to hand work to the helpers, so she looks for a place to list them when starting a session. Finding none that fits, she considers adding them beside the lead's other tools.

Neither place is right. In Managed Agents, the lead is called the coordinator, and the list of agents it may delegate to is its roster. The roster belongs in `multiagent`, a top-level field on the agent itself. It does not go on `sessions.create()`, and it does not go in `tools[]`.

To add a third helper later, she updates the coordinator agent first and then starts a session that references it. She writes no delegation tools of her own, because a coordinator receives them automatically.